MCP Server Cards, metadata documents that describe Model Context Protocol (MCP) servers without requiring a connection, enable three use cases listed in SEP-2127, a proposal created on 2026-01-21. Autoconfiguration lets IDE extensions configure themselves when pointed at a domain. Automated discovery lets clients and registries crawl domains to build ecosystem-wide server indexes. Reduced latency comes from displaying server information and metadata without opening each advertised endpoint.